A cybersecurity firm billed in US dollars wants its provisioning service to give one incident responder a personal Claude budget of $750 a month and save a record of the change in its own database.

The Spend Limits API handles this for Claude Enterprise organizations by setting a per-user override, a limit that applies to a single member. The call requires an Enterprise Admin API key with `write:spend_limits`. Because `amount` is a string in cents for USD, $750.00 is written as `"75000"`. In the Python SDK:

```python
import anthropic

client = anthropic.Anthropic()

spend_limit = client.beta.organization.spend_limits.set(
    scope={"type": "user", "user_id": "user_01AbCdEfGh"}, amount="75000"
)
print(spend_limit.id, spend_limit.amount)
```

The response is a `spend_limit` object. For the database record it offers `id` (for example `spl_01RsTuVwXyZaBcDeFgHiJk`), `created_at`, `updated_at`, `scope`, `amount`, `currency`, and `period`, which reads `"monthly"`.